**Q: Didn't the Ruby SDK drop haiku-3 back in summer 2025 when it cleared out the old models?**

You are mixing up two events. Version 1.3.0 of the Anthropic Ruby SDK, released on 2025-07-28, removed older deprecated models. The deprecation of haiku-3 came much later, in version 1.23.0 on 2026-02-19. The actions also differed in kind: the 1.3.0 change was a removal of models that were already deprecated, while the 1.23.0 change was a deprecation of haiku-3. If you are tracing when haiku-3 was marked deprecated in the Ruby SDK, the release to cite is 1.23.0, and the July 2025 cleanup in 1.3.0 is a separate change.